**Before and after: how the key looks on the wire**

*I'm writing the upgrade ticket for API version `2026-10-21`. Someone mentioned authentication "moved". Do we need new keys or some server setting?*

What moved is the HTTP header that the Anthropic SDKs and the `ant` CLI put your key in. Their releases for API version `2026-10-21` send it like this:

```text
# Before
X-Api-Key: <key>

# After
Authorization: Bearer <key>
```

The Claude API accepts a key in either header, so the API side needs nothing from you. Your ticket should list everything that reads or sets `X-Api-Key`: proxies, gateways, and code in your own program such as middleware, log filters and test stubs. Change those to use `Authorization`, or send the key in `X-Api-Key` yourself. Foundry clients are an exception and send `X-Api-Key`.